Three questions come up when a public HTTPS page is being prepared for AI agents: which WebMCP tools it registers already, which tools it should gain, and which actions agents must never be handed. Each question matches one part of a three-part build plan, under the headings registered tools, recommended tools and do-not-expose list. The plugin in the Claude marketplace that produces this plan for a page is WebMCP Evaluator.